The cloud team at a solar-panel quoting service dislikes exempting a whole outside account from its AWS organization policy and asks for the smallest possible opening.

For customer-owned storage on Amazon S3, the Enterprise Frontier Safeguards (beta) feature that keeps Sealed Safety Data in a bucket in your own cloud account, a narrower exception must allow two calls: `sts:AssumeRole` and `sts:SetSourceIdentity`. The callers are IAM roles in Anthropic's AWS account whose names start with `anthropic-storage-broker-` or `anthropic-review-broker-`, so both prefixes need to be covered.

An exception that permits those two calls should be enough, but Anthropic has seen **Test setup**, the Claude Console's check of the setup, pass only with the account-wide exception. The test also never tries the `review` role, so a pass doesn't show that `anthropic-review-broker-` is covered.